**Q: Can I exercise a command hook straight from the shell instead of triggering it inside Claude Code?**

You can. Claude Code hooks receive JSON on stdin, so the plugin-dev plugin's hook-development skill tests a command hook by piping sample JSON into the script and printing the exit code from `$?`:

```bash
echo '{"tool_name": "Write", "tool_input": {"file_path": "/test"}}' | \
  bash ${CLAUDE_PLUGIN_ROOT}/scripts/validate.sh

echo "Exit code: $?"
```

For hooks, exit code `0` means success, `2` means a blocking error, and any other code is a non-blocking error.

To confirm that a hook outputs valid JSON, the skill captures the output and passes it through `jq`:

```bash
output=$(./your-hook.sh < test-input.json)
echo "$output" | jq .
```